A computer science student has a free afternoon and wants a research assistant running in her browser. She needs the exact order of steps.

The Chat SDK × Claude Managed Agents quickstart (`managed-agents/chat-sdk` in anthropics/claude-quickstarts) requires Node 22.9 or later and `@anthropic-ai/sdk` 1.0 or later, both already declared in `package.json`. Setup goes in this order:

```
cp .env.example .env
npm install
npm run setup
npm run dev
```

After copying the file, she adds Anthropic auth, either by filling in `ANTHROPIC_API_KEY` or by running `ant auth login` once. `npm run setup` prints `CLAUDE_AGENT_ID` and `CLAUDE_ENVIRONMENT_ID`, and she copies both into `.env` before starting the server. With `npm run dev` running, she opens `http://localhost:3000`, clicks **New chat** and asks for a brief on any topic.